**Q: I assumed that after warming Claude's cache I could rebuild the prompt however I like, as long as it's roughly the same document. Is close enough good enough?**

No. In speculative prompt caching (sending a 1-token Claude API request to fill the cache while the user types), the warming request and the actual request must use exactly the same context to get a cache hit. The Claude Cookbook's Python recipe avoids drift by never rebuilding the context. It deep-copies the message that was warmed and adds the question as another text block after the cached one:

```python
import copy

cached_message = copy.deepcopy(initial_message)
cached_message["content"].append(
    {"type": "text", "text": f"Answer the user's question: {user_question}"}
)
```

`initial_message` is the message sent during warming, with its context block marked `"cache_control": {"type": "ephemeral"}`, and that block stays untouched.